**Q: Checking my understanding of the comps step in Anthropic's initiating-coverage skill: you take the enterprise value from the median multiple, strip out net debt, then divide by the share count. Right?**

That's correct. In the comparable-companies step of the Task 3 valuation workflow (equity-research plugin, anthropics/financial-services), the implied enterprise value (EV) from the median peer multiple becomes a per-share figure in two moves. Subtracting net debt, meaning debt minus cash, gives implied equity value. Dividing that by shares outstanding gives the implied price per share. The workflow illustrates the bridge with made-up numbers:

```
Implied EV (Median)        $7,590M
- Net Debt                 ($450M)
= Implied Equity Value     $7,140M

Shares Outstanding         100M
Implied Price/Share        $71.40
```